Plenty of people visit the website of Keiko's language school, yet very few join the mailing list. She has a form, a pop-up and flyers at the front desk, and she cannot tell which one deserves attention first.

The Email List Growth - Automations.app plugin in the Claude marketplace includes `email-list-growth-audit` for this situation. Its listing says the skill audits a website URL or signup funnel, the series of steps from visit to subscription, and prioritizes email list growth across popups, forms, landing pages, social and offline channels. The listing also says when to reach for it: "Use for a growth plan or low signup rates."

Keiko's trouble is low signup rates, and what she lacks is an order of priorities across online and offline channels. She installs the plugin with "Add to Claude", and her school's URL is the thing to audit.